**Q: Chatty question, sorry! We're wiring alerts onto the AWS KMS key behind our Anthropic CMEK setup. Where would the events come from, and should every error page someone?**

Your cloud's audit log is the place to look. It can record every operation Anthropic performs with your customer-managed encryption key (CMEK). On clouds where that logging has to be turned on, Anthropic's setup page for your key management service lists it as a prerequisite, so check that list first.

Hold off on paging for every error. In AWS CloudTrail, some CMEK entries are expected errors, so an alert rule needs to tell those apart from the rest.